A student building a Windows app for a remote music lesson wonders when his code should ask for the other person's camera feed: right at startup, or later.

The Zoom plugin's guide to the Zoom Video SDK on Windows says later. An app should subscribe to video only after one of two callbacks has fired: `onUserJoin` or `onUserVideoStatusChanged`. These are methods on the delegate the app registers with the SDK, and the second is where the app handles changes in users' video status. The rule appears in the guide's production checklist as "Video: Subscribe only after onUserJoin/onUserVideoStatusChanged". The guide's review found that all of the Windows samples followed this pattern correctly, so the student can take their subscription timing as a model.